Bedrock and Azure AI Foundry each had string settings among the baseline Claude Desktop MDM keys listed under v1.3036.0, dated 2026-04-16. On Azure AI Foundry, the resource name is `inferenceFoundryResource` and the API key is `inferenceFoundryApiKey`. On Bedrock, the AWS region is `inferenceBedrockRegion`, the base URL is `inferenceBedrockBaseUrl` and the bearer token is `inferenceBedrockBearerToken`. An AWS profile name goes in `inferenceBedrockProfile`, and the AWS config directory goes in `inferenceBedrockAwsDir`.